**`claude -p` with `/goal`**

The `-p` flag runs Claude Code non-interactively, and passing it a `/goal` prompt runs the goal's whole loop in a single invocation. A goal is a completion condition that Claude keeps working toward across turns. This command also selects auto mode with `--permission-mode auto`, so that Claude can edit files:

```bash
claude -p "/goal CHANGELOG.md has an entry for every PR merged this week" --permission-mode auto
```

To stop the goal before it resolves, interrupt the process with Ctrl+C.